Google Cloud's Agent Platform answers with HTTP 401 when the Google Cloud credentials on a request have expired. If Claude Code receives that 401, because the credentials lapsed or were rejected, it shows a message beginning `Google Cloud credentials expired or invalid`. A 403 from Agent Platform is a different matter, an authorization denial, and appears as `Google Cloud authentication failed`. Versions of Claude Code earlier than v2.1.273 displayed `Please run /login` or `Failed to authenticate` for the 401.